A freelance developer gives his coding sessions long, odd titles with punctuation in them. When he quits, he copies the line printed at exit and pastes it later to pick up where he stopped. He noticed that his titles have vanished from that line.

This was a deliberate change in Claude Code 2.1.299. The resume command printed at exit now names the session by its ID and no longer by its name, so that nothing in a session name can run when the line is pasted.

Worktree sessions got a further adjustment. If the long flags do not fit the terminal, the printed command uses the short forms `-w` and `-r`. If neither form fits a kept worktree, rows above the command say where to run it. The developer can keep copying the line as printed, reading those rows when they appear.